A fund administrator reviewing a submitted TRES Finance rollup rule sees that it starts in the year 1 and ends in the year 9999. She wonders whether someone made a typing error that should be reported.

The dates are not an error. The values `"0001-01-01"` for `startDate` and `"9999-12-31"` for `endDate` are sentinels, placeholders for a range with no bound on that side. The tres-rollup-review skill in the TRES Finance plugin for Claude Code treats unbounded dates as normal and preferred, so they are not a finding in a review.

They do need handling in queries. The skill tells Claude that if `startDate == "0001-01-01"` or `endDate == "9999-12-31"`, it should omit that bound instead of passing the sentinel, because the sentinel may not parse. A rule with a real start date and a sentinel end date is therefore queried with only its start date.